Comparing uptake of classic projects with uptake of the new projects experience requires adoption breakdowns, as does seeing how far skills and connectors have spread. A Claude Enterprise organization finds these in the project, skill, and connector usage data of the Claude Enterprise Analytics API. Headcount questions are different: weekly, daily, or monthly active users, seat counts, and pending invites for the organization as a whole come from the same API's activity summaries.